**The template behind a company-specific data analysis skill**

Anthropic's GitHub repository anthropics/knowledge-work-plugins contains a data plugin, which turns Claude into a data analyst collaborator for SQL queries, data exploration, visualization and dashboards. One of the plugin's skills is data-context-extractor, and among that skill's reference files is `skill-template.md`. This file is the pattern to follow when generating a new data analysis skill for a particular company. It is written with bracketed placeholders, and every `[PLACEHOLDER]` value is meant to be replaced.

The template opens with frontmatter, the block of metadata at the top of the skill file. The name follows the pattern `[company]-data-analyst`. The description states that the skill gives context for querying the company's warehouse type, including entity definitions, metric calculations and common query patterns. It then names three primary use cases and extends coverage to any data questions that require company-specific context.

After the title `# [COMPANY] Data Analysis`, the body runs through nine sections in this order:

1. SQL Dialect
2. Entity Disambiguation
3. Business Terminology
4. Standard Filters
5. Key Metrics
6. Data Freshness
7. Knowledge Base Navigation
8. Common Query Patterns
9. Troubleshooting

The first of the nine takes its content from another file. Its heading carries the company's warehouse type, and its body is the matching dialect section inserted from `sql-dialects.md`:

```markdown
## SQL Dialect: [WAREHOUSE_TYPE]

[INSERT APPROPRIATE DIALECT SECTION FROM sql-dialects.md]
```

The warehouse type therefore appears twice near the top of a generated skill, once in the frontmatter description and once in the SQL Dialect heading.